**Does `source_type: "direct"` on a Compliance API group mean direct membership, as opposed to nested groups?**

No, the field describes where the group came from. `direct` marks a group someone created manually through claude.ai. `scim` marks one synced from an external identity provider over SCIM (System for Cross-domain Identity Management). Here is part of a synced group's record:

```json
{
  "id": "rbac_group_01P9qRsTuVwXyZa2BcDeFgHjK",
  "name": "Engineering",
  "source_type": "scim",
  "roles": ["rbac_role_01N2pQrS8tUvWxYz5AbCdEfGh"]
}
```

Group IDs begin with `rbac_group_`. The `roles` array lists the IDs of roles assigned to the group, and those values match the `id` fields that List Compliance Roles returns, so you can join the two results to get role names.